**`replayed` on `content_block_delta`**

`replayed` is a field of `content_block_delta` events in Resumable Messages, a Claude API beta. It is `true` for output that the paused response already returned and `false` for new output. The stream of the resuming request sends the incomplete block again from its start:

```sse
event: content_block_delta
data: {"type": "content_block_delta", "index": 0, "replayed": true, "delta": {"type": "text_delta", "text": "An ind"}}

event: content_block_delta
data: {"type": "content_block_delta", "index": 0, "replayed": false, "delta": {"type": "text_delta", "text": "ex speeds up"}}
```

A display should skip a replayed delta if it already showed that output.